# One team, two deployment styles, two dump commands

A brewery-software company tests its recipe-scaling agents on Docker Compose and serves customers from Kubernetes. Both run self-hosted Claude Managed Agents, and an engineer hoped to reuse a single pre-upgrade backup line.

The encryption step is shared, but `pg_dump` runs differently. On Kubernetes it runs from the upgrade machine against a connection string:

```bash
set -o pipefail
PGSSLMODE=require pg_dump -d '<connection-string>' -Fc \
 | age -r "$(cat cma-backup.agepub)" -o cma_server-<old-version>.dump.age
```

On Docker Compose it runs inside the `postgres` service, launched from the old Compose directory:

```bash
set -o pipefail
docker compose exec -T postgres sh -c 'pg_dump -U "$POSTGRES_USER" -d "$POSTGRES_DB" -Fc' \
 | age -r "$(cat cma-backup.agepub)" -o cma_server-<old-version>.dump.age
```

Leave the `$POSTGRES_USER` and `$POSTGRES_DB` variables unchanged. In both, `<old-version>` is the old release's number, `cma-backup.agepub` is the public backup key, and the output name must be unused, because `age` overwrites files.